A cautious programmer adds a check on data coming back from the API to the `ant` CLI, arguing that it gives a clearer error.

`REVIEW.md` in anthropics/anthropic-cli has reviewers report this as Important. The rule covers a new runtime check of an API response, including a model's tool input, and a new runtime type check of input the caller's types cover, even in a language that doesn't enforce them, where the code could go on without it. A clearer error for a value that would fail anyway is no reason, nor is idiom or robustness.

Four cases are exempt: a null check on an optional value; a value deciding a security or permission question; a tool runner parsing a model's tool input into the tool's declared type; and reading into an error body that may not be an object, where the read would otherwise throw (its fields still pass through as-is).